A job interview simulator names two backup models, on the theory that the second covers for the first when it is busy. On hiring-season evenings, candidates still see declined answers, and the second backup shows no usage for those turns.

This is how server-side fallback, a Claude API beta (header `server-side-fallback-2026-07-01`), treats a busy model. When the fallback model is rate limited or overloaded, the chain stops: no later entry in `fallbacks` runs. The fallback model's 429 or 529 error isn't passed along either. The caller receives the previous model's refusal, so a handler that waits for those status codes never fires for it. The simulator can detect the case by reading `stop_details.recommended_model` on the refusal, which names the model that was rate limited or overloaded. The second entry in the list is not a safeguard against the first one being full.